**Q: I figured the token counts on the Claude API's own OpenTelemetry spans are exactly what we pay for, since they come from the server. Safe to treat them as the bill?**

No. For a Messages API request, the counts on the API's spans can include tokens that aren't billed. One example is a refusal that happens before any output: in some categories it isn't billed, yet its span still records the tokens.

The API spans also keep their counts when your application cancels the request. That sets them apart from the Anthropic SDK span, whose counts come from the response and can be lower or absent for a failed or canceled request. Read API span counts as token usage that may include unbilled tokens.